**Q: Our project documents are spread over several SharePoint sites and OneDrive. Can Claude just read them, or can it also tidy them up, like renaming and moving files?**

Both are possible with a work or school account, but the second has a condition. Through the Microsoft 365 connector, Claude can search and analyze documents across SharePoint sites and OneDrive libraries.

Changing files requires write actions, the connector's ability to modify content, to be on for your organization. When they are, Claude can create, update, copy, move, rename, and delete files in OneDrive and SharePoint. When they aren't, Claude is limited to searching and analyzing. In either case access is delegated, so Claude touches only what your own Microsoft 365 account can already read or change.